Three fixes have gone into a fintech team's internal plugin this month, yet the developers running Claude Code still hit the old bugs. Lucía, who maintains it, confirms that the commits are in the repository and that auto-update is on for the marketplace, the repository from which managed settings install the plugin. Then she opens the plugin's `plugin.json` and finds that `version` hasn't changed since the first rollout.

That explains the symptom. When `plugin.json` sets `version`, Claude Code compares the value to decide whether an installed plugin has an update, so it must be raised with every release. Pushing new code under the old value isn't enough.

Lucía raises `version`, pushes, and adds the bump to her release checklist. The rule applies to Team or Enterprise organizations rolling out through Claude Code managed settings whenever `version` is set.